The Plugins group in Claude's Organization settings replaces two earlier areas, Plugins & skills and Connectors. Inside it are separate pages for plugins, connectors, policy, marketplaces, and requests. Most existing admin controls stay in place, and the controls for plugins and for connectors stay mostly separate even though they share a group. The change is part of the unified Plugins rollout, which begins for Team plans on November 30, 2026 and reaches Enterprise plans in the following weeks.